Aisha, a product manager for a furniture store's chat assistant, looks at a batch of invented inputs and wants to know what assumptions produced them before she trusts them for testing.

The Claude Cookbook's Python notebook "Generate synthetic test data for your prompt template" shows those assumptions as planning text, which `claude-sonnet-5-5` writes in `<planning>` tags and `print(planning_text)` displays. The plan first summarizes the prompt template's purpose. It then covers each variable: who would supply it in production, and what a realistic value looks like in length, format and tone.

In the Acme support bot example, DOCUMENTS would come from the company or a developer and run several hundred words, with headings or Q&A format and a neutral, professional tone. QUESTION would be typed by a human customer and be casual, one to a few sentences long. Aisha can edit any description that doesn't match her store.